`mcp-inspector --cli` and `mcpdo` are two command-line clients for Model Context Protocol (MCP) servers in the `@modelcontextprotocol/inspector` package, and they differ in lifecycle. `mcp-inspector --cli` connects, runs one `--method` and disconnects, keeping no state between runs. That suits CI assertions and producing one JSON blob per run. The experimental `mcpdo` connects once and keeps named connections in a daemon. It fits exploring a server, agent tool use, and multi-step flows over one session, such as tasks, subscriptions and elicitation.